**Saying where a Claude Tag federated failure happened**

To tell Anthropic where a problem with a federated connection occurred, identify whose setup it was and the place in which it showed up. For Claude Tag's federated agent access, which covers gateways, AWS roles, Google Cloud identities, and authorization servers, that means writing down your organization name and the channel where it happened. Put both in the message to your Anthropic account team when troubleshooting hasn't fixed the problem, and keep tokens out of that message.